**I marked my function definitions `strict`, so Claude's tool arguments must match my schema through the OpenAI SDK, right?**

No. Anthropic's OpenAI SDK compatibility layer for the Claude API ignores `strict` on function definitions, so the tool use JSON is not guaranteed to fit the schema that you supplied. The other three fields, `name`, `description` and `parameters`, are fully supported.

Support is the same for both styles of definition: `tools[n].function` and the older `functions[n]`. OpenAI has deprecated `functions` and recommends `tools`, but switching between them won't activate `strict`. When you need strict schema validation, call the native Claude API and use its structured outputs feature.